When a data breach, litigation threat or regulatory inquiry is unfolding and a lawyer needs context fast, the tool intended for it in Anthropic's legal plugin (repository anthropics/knowledge-work-plugins) is the `/brief` skill. The same skill covers two calmer cases as well: looking into a particular legal question across an organization's internal sources, and beginning the day with a sweep of email, calendar and contracts for items that matter to legal work.